**Temporary authorizations from Link**

Link, Stripe's digital wallet, may place a temporary authorization on the selected payment method when a user approves a Claude Duet purchase. The final charge is completed only if the merchant completes the purchase. If the purchase fails, it may still appear as pending on the selected funding method for a time. Link works in Claude Duet, a research preview for Pro and Max plans in the US, with a US payment method.